**Can one agent have Anthropic's Excel skill and our in-house skill at once, or is it one kind per agent? Using Python.**

One agent can have both. In Claude Managed Agents (beta), the `skills` list passed at agent creation accepts pre-built and custom entries together:

```python
import anthropic

client = anthropic.Anthropic()

agent = client.beta.agents.create(
    name="Financial Analyst",
    model="claude-opus-5-6",
    system="You are a financial analysis agent.",
    skills=[
        {
            "type": "anthropic",
            "skill_id": "xlsx",
        },
        {
            "type": "custom",
            "skill_id": "skill_01AbCdEfGhIjKlMnOpQrStUv",
            "version": "latest",
        },
    ],
)
```

The first entry names the pre-built Excel skill by its short name, `xlsx`, and omits `version`, which then defaults to `latest`. The second points to a custom skill, so replace the sample ID with the `skill_*` ID returned when you created yours. Amazon Bedrock differs, as agents there get skills from folders without the Skills API.